The workflow skill is part of the CoSens plugin in the Claude marketplace. It tells Claude to use the CoSens RSI tools for two things: reusing Recipes before a task and learning reusable methods. The plugin's listing describes Recipes as learned from completed work. The plugin also includes the skills document, recall and remember.